# Briefing: checks and lasting changes in the beta Claude API

Three organization endpoints in the beta Claude API check something while leaving stored configuration alone. Two concern plugin marketplaces, which are where an organization's Plugins live, and one concerns telemetry destinations, the OpenTelemetry destinations an organization registers.

**Marketplace validation.** Both validation calls report whether a plugin marketplace would synchronize into claude.ai, and neither connects nor stores it. They differ in where the marketplace comes from.

- `POST /v1/organizations/plugin_marketplaces/validate_repository` checks a marketplace held in a public GitHub repository.
- `POST /v1/organizations/plugin_marketplaces/validate_archive` checks one uploaded as a `.zip` of the marketplace directory.

**Destination testing.** `POST /v1/organizations/telemetry_destinations/{destination_id}/test` sends a test span and leaves the destination's configuration, `state` and `delivery_health` as they were. It also works on a disabled destination. Scripts should read the outcome from the response's `result`, whose type is `success`, or `failure` with the reason in `error`. The HTTP status is 200 regardless of whether the destination replied with a 2xx status.

**A call that does change things.** Update Plugin Marketplace, `POST /v1/organizations/plugin_marketplaces/{marketplace_id}`, sets the default installation setting of one of the organization's own marketplaces. An installation setting says which members a Plugin is for. Each Plugin in that marketplace that lacks its own setting takes the default as its organization-wide setting, and Plugins added later do too. Reading the marketplace by ID uses `GET` on the same path.